The science reference of the `k12-lesson-plan-creation` skill in anthropics/k12-teacher-skills makes grade band the primary structural branch of a lesson and defines four bands. K–2 means concrete phenomena, teacher-facilitated sensemaking, and oral and drawn models. Grades 3–5 are transitional: written Claim-Evidence-Reasoning (CER) begins, with mechanistic models and simple data analysis. Grades 6–8 are integrated across disciplines and use quantitative reasoning and formal argumentation. Grades 9–12 involve mathematical modeling, extended investigations and societal/ethical dimensions.